Two files named CLAUDE.md matter during setup of the ip-legal plugin in Anthropic's claude-for-legal repository. The one at `${CLAUDE_PLUGIN_ROOT}/CLAUDE.md` is a template that supplies the section structure. The one at `~/.claude/plugins/config/claude-for-legal/ip-legal/CLAUDE.md` is the completed practice profile, a description of the lawyer's IP practice phrased in their own words where possible. Turning the first into the second, and making any missing parent directories along the way, is the job of the `cold-start-interview` skill.